**`401` in the `mcp-proxy` log**

`401` in the `status` field of a `request completed` line is normal for a Claude Enterprise MCP tunnel as long as the user has not yet signed in to the connector. These lines come from `mcp-proxy`, the tunnel stack's proxy, and `status` is your MCP server's response. The test call itself should produce `200` or `202`. Any other status for that call, or the absence of a line for it, is the signal to find where the request failed.